**If–then rules for the two EFS storage settings**

Each workspace's **Enterprise Frontier Safeguards** card carries two storage settings. Enterprise Frontier Safeguards (EFS) is in beta. Sealed Safety Data means encrypted prompts, responses, and model reasoning. Transcripts are readable copies of prompts and responses. Safety Cases are records your team reviews, and they contain no prompt or response text.

1. **If a workspace uses EFS,** set **Sealed Safety Data storage**. It decides where Anthropic sends Sealed Safety Data, it's required, and your own storage is all it offers.
2. **If you want Transcripts or Safety Cases in a bucket,** expect both. **Safety Case and Transcript storage** sends them to the same bucket, and neither can be chosen alone.
3. **If the workspace is on Claude Platform on AWS or Claude Models on Google Cloud (Anthropic managed),** fill in **Safety Case and Transcript storage** as well, since EFS requires it there.
4. **If the workspace is on Claude Platform,** that second setting is optional.
5. **If you leave it without a bucket on Claude Platform,** your team receives Safety Cases only when your organization has access to the Safety Cases API.
6. **If the setting reads Not copied to your storage,** Anthropic isn't copying Transcripts and Safety Cases to your storage.
7. **If you want a single Amazon S3 bucket on Claude Platform,** select the **Sealed Safety Data storage** bucket for the second setting too, provided it can receive Transcripts and Safety Cases.
8. **If you want a single Google Cloud Storage bucket on Claude Platform,** select the same bucket, provided the Data retention page shows that setting.
9. **If you skipped reuse at first save,** rules 7 and 8 still apply, because you can select the bucket later.